A freelance developer inherits a Windows recording tool that uses the Zoom Meeting SDK. Before she writes a new listener class, she needs to know exactly which functions it has to define.

The Virtual Method Implementation Guide in the partner-built Zoom plugin (Anthropic's knowledge-work-plugins repository) describes three ways to find them. She can grep the SDK headers for pure virtual methods, which end in `= 0`. She can compile and read the errors, which name a forgotten method. Or she can open the interface header file and look manually for methods marked `= 0`, as in this shortened example:

```cpp
class IAuthServiceEvent {
public:
    virtual ~IAuthServiceEvent() {}
    virtual void onAuthenticationReturn(AuthResult ret) = 0;  // <-- REQUIRED (= 0)
    virtual void onLogout() = 0;  // <-- REQUIRED (= 0)
};
```

The search matters because one missing method causes abstract class errors at compile time.